Errors from the Go SDK's session tool runner, which executes custom tools in Claude Managed Agents, fall into two groups. The error that reports a terminated session is tolerated, and anything else counts as a failure. To tell them apart, compare each error against the value `anthropic.ErrSessionTerminated` using `errors.Is` while ranging over `runner.All()`, having already deferred the runner's cleanup.

```go
defer runner.Close()
for _, err := range runner.All() {
    if err == nil || errors.Is(err, anthropic.ErrSessionTerminated) {
        continue
    }
    panic(err)
}
```